**How to Ask Adobe for Creativity for Shorter, Resized, or Platform-Specific Content**

The Claude marketplace listing for the Adobe for Creativity plugin says that users can adapt work for different platforms, edit multiple assets at once, and complete multi-step creative workflows for polished results. Three of its example prompts deal with cutting video and fitting content to a destination.

**To shorten a video.** The listing calls this use "Quick Cut." State the kind of result and its length, as in the example prompt:

> "Create a 30-second highlight reel from this video."

**To resize a video.** Name the place where the video will appear. The example prompt is:

> "Resize this video for YouTube shorts."

This wording gives a destination and includes no pixel dimensions or aspect ratio.

**To turn one post into several versions.** The listing calls these versions social variations. Put the platforms in a single request, as the example does:

> "Create social variations of this post for Instagram, LinkedIn, and TikTok."

The three requests change different things. A Quick Cut prompt asks for a highlight reel of a stated duration, a resize prompt asks for the video to fit a named format, and a social variations prompt asks for versions of one post for several networks. The first two examples start from a video, while the third starts from a post.